`mcp.allowed_hostnames` governs two groups of token endpoints for a self-hosted Claude Managed Agents server. One group refreshes `mcp_oauth` vault credentials. The other consists of the endpoints named by the OAuth authorization servers that you list for workload authorization grants. In both groups, the endpoint's host must appear in `mcp.allowed_hostnames` before the server connects to it.